**A weather tool that rejects an empty location**

A weather lookup written in Python for Claude has two outcomes. With an empty location, it stops and raises a `ValueError`, giving Claude a clear error message. With a location supplied, it goes on to call a weather API and returns the result as JSON. This pairing of input validation and a clear error is what the Claude Academy course on Claude with Google Cloud's Vertex AI illustrates with its example tool function, `get_weather`.